Chariot, a plugin for Claude aimed at nonprofits, gives a user several ways to work with donations once a Chariot account has been connected. The user can look up donations, create them and reconcile them. Checks received by mail can be processed through the plugin as well, and the details of a donation can be edited.